Structured outputs or strict tool use bring four cases in which server-side fallback, a Claude API beta, returns a refusal with no further attempt. They apply when the requested model or a fallback model is later than Claude 5.5. Two hold with or without streaming: the refusal comes after output that didn't match your schema, or the API can't enforce the schema on the fallback model. Two hold only on a stream: the refusal cuts off a strict tool call, or text was already delivered and the request has a JSON output format.